Either change how responses are scored or put the expected answers in front of a person: those are the options once it turns out that a model wrote the references for an eval of a Claude API application. Left alone, similarity scoring credits responses for resembling that model. The human route means verifying a sample of the references before relying on them. The scoring route drops reference similarity in favour of a rubric or a pairwise judge.